# Troubleshooting: A Delete Workspace Member Call on the Claude API Did Not Return 200

**Situation.** A script sends `DELETE /v1/organizations/workspaces/{workspace_id}/members/{user_id}` to the Claude API to remove a user's membership in a workspace, and it needs to tell success from failure.

**What success looks like.** A completed removal returns HTTP 200 with an object made of `type`, `user_id` and `workspace_id`. The last two are strings. The `type` field names the deleted object type and never varies for workspace members: it reads `"workspace_member_deleted"`.

```json
{
  "type": "workspace_member_deleted",
  "user_id": "user_01WxYzAbCdEfGhJkMnPqRsTu",
  "workspace_id": "wrkspc_01AbCdEfGhJkLmNpQrStUvWx"
}
```

**The status is 403.** Open the response body and read the nested field `error.details.error_code`. The one error code listed for Delete Workspace Member is `sandbox_egress_restricted`, and its HTTP status is 403. A script that logs only the status line will miss this code, since the code lives in the body.

**The error is something else.** Delete Workspace Member, like every method of the Claude API, can also return the general HTTP errors. Error handling should not assume that `sandbox_egress_restricted` is the only way the call can fail.

**Checking the request.** Confirm that the method is `DELETE` and that the workspace ID comes before `members/` in the URL, with the user ID last.